A market research lead, Dominika, wants one agent to break a large report into parts and hand those parts to helper agents, including copies of itself.

The Anthropic Terraform provider handles this through the `multiagent` block of `anthropic_beta_bedrock_agent`, its resource for a Managed Agents agent on Amazon Bedrock. The block requires a `coordinator` attribute, the only type Amazon Bedrock supports. Under it, the optional `agents` list names the agents the coordinator may spawn as session threads, and it takes 1–20 entries. An entry can be an agent ID string, a versioned reference of the form `{"type":"agent","id","version"}`, or `{"type":"self"}`, which allows the agent to invoke itself recursively. To let the agent spawn itself, Dominika writes the Terraform form of that last option:

```terraform
multiagent = { coordinator = { agents = [{ self = {} }] } }
```